**How do I stop users from switching off the corporate launcher in Claude Desktop on 3P?**

Set `claudeCodeProcessWrapperEnabled` in the device's managed profile. That key, set to `true`, makes Claude Desktop start Code sessions through your launcher, and users can't change a managed profile.

Two details matter for placement. Add the key to the same profile that holds the other app-behavior keys you use. Then look at what else the profile sets: if it contains any key that isn't an app-behavior key, you also need to keep the device on its managed profile, which is a separate documented step.